A maintenance technician prints the floor map on a black-and-white printer before walking the line. Green and red boxes come out as similar greys, and he still needs to tell which machines are stopped.

The floor schematic in the Claude for Manufacturing plugin, a redrawn map of the plant's floor, does not depend on color alone. Its artifact style guide has every machine box print a state word beside the machine's name and figures. The seven words are `OK`, `WATCH`, `POOR`, `DOWN`, `NO DATA`, `OEE N/A` and `UNCONFIRMED`.

The word is set in `--font-mono`, the monospace font token, and never below `--text-xs`, the smallest text size in the guide's tokens at `0.75rem`. The guide states the principle in one sentence: "Colour is never the only signal." The technician looks for boxes marked `DOWN`.